**On Claude Platform on AWS, when does Access Transparency kick in?** *I only know the Google Cloud setup and don't want to assume they match.*

Claude Platform on AWS has two triggers, each acting on a single workspace: turning on Enterprise Frontier Safeguards (EFS, in beta) for the workspace, or attaching a customer-managed key to it. Claude Platform and Claude Models on Google Cloud (Anthropic managed) have those two plus a third, turning off Anthropic Human Review.

Access Transparency records Anthropic personnel access to the data it covers. After it turns on for an AWS workspace, you can't turn it off. A company that offers EFS to its customers follows different rules in the organization carrying that customer traffic.